**Is there a rule of thumb for "edit the existing agent" versus "make a second one" in Claude Managed Agents? My code-review agent works well, and now I also want something that drafts release notes.**

Ask whether you would give the result the same `name`. An agent in Claude Managed Agents is a persisted, versioned object holding a model, system prompt, tools, MCP servers and skills. When it remains conceptually the same agent with adjusted behavior, such as your code reviewer with a sharper prompt or one extra tool, update it with `POST /v1/agents/{id}`. A different persona or purpose calls for a new agent through `POST /v1/agents`. You would not name a release-notes writer "code reviewer", so create that one as a separate agent.